**I've run sequencing workflows for years. Is the pipeline support in Claude's Bio Research plugin limited to RNA-seq on my own files?**

It is broader on both counts. The Bio Research plugin for Claude can launch nf-core bioinformatics pipelines for three kinds of analysis: RNA-seq, variant calling and ATAC-seq. The input is not restricted to your own files either. These pipelines can run on local data or on public GEO/SRA data, meaning data from the Gene Expression Omnibus and the Sequence Read Archive. You could, for example, launch an ATAC-seq pipeline on a public GEO/SRA dataset or a variant calling pipeline on local files. Sequencing pipelines are one of the common workflows that the plugin's listing names.